**When is going back to the previous release the right call for self-hosted Claude Managed Agents, as opposed to pushing forward?**

It depends on whether the upgrade finished. A rollback takes your deployment off the new release and returns it to the old one, the release that was running before you upgraded. It is meant for the case where the upgrade causes a problem that you can't fix. A failure of the upgrade itself is a different situation. Troubleshoot that first, since you might still be able to complete the upgrade and stay on the new release. So ask two questions in order: can the upgrade still be finished, and can the problem it caused be fixed? If you are left with a problem that has no fix, roll back.